**How to give a self-hosted Claude Managed Agents agent the tools of an MCP server**

These steps connect an agent to a Model Context Protocol (MCP) server, a service that offers tools for working in another system. Your self-hosted server begins with an empty allowlist and connects only to hosts that appear on it, so finish the settings work before you save the agent.

1. Open the YAML settings file and list the MCP server's exact hostname under `mcp.allowed_hostnames`. When an `mcp` section is already present, edit it instead of adding a second one.

   ```yaml
   mcp:
     allowed_hostnames:
       - mcp.example.com
   ```

   The entry matches that name alone. A subdomain of `mcp.example.com` needs an entry of its own.

2. Check whether the host runs anything besides the MCP server. If it does, write the entry with its port:

   ```yaml
   mcp:
     allowed_hostnames:
       - mcp.example.com:443
   ```

   An entry with no port lets anyone who can save an agent aim that agent at any port on the host.

3. Apply the change to your server.

4. Add the MCP server's URL to the agent with the MCP connector. HTTPS is required, with one exception: a host that is a loopback address.

5. Save the agent.

If the MCP server authenticates with OAuth, put the exact hostname of its token endpoint in `mcp.allowed_hostnames` as well. Your server calls that endpoint to refresh the access token, and without the entry the agent loses access once the token expires.